After your tunnel stack is up inside your network, the private MCP servers it exposes can be used in two places on Claude Platform. If your application sends requests through the Messages API, it can call the tunneled servers from there. If you want an agent to have them, attach a server to the agent while creating a Claude Managed Agents session. Both routes lead to the same servers through MCP tunnels, which are in research preview.